For a throwaway scripted Claude Code session that shouldn't turn up later in up-arrow history, `--continue`, or `--resume`, you can stop Claude Code from writing either the transcript or the prompt history. Do it by setting the environment variable `CLAUDE_CODE_SKIP_PROMPT_HISTORY` before the session starts. The line below the input box then begins with `Transcript saving is off — CLAUDE_CODE_SKIP_PROMPT_HISTORY is set`.